# Adaptive thinking on the two Microsoft Foundry hosting options

Adaptive thinking is the mode in which Claude determines, for each request, whether to think and for how long, with no token budget set by the developer. Microsoft Foundry offers Claude under two hosting options, and they support adaptive thinking on different sets of models.

Microsoft Foundry (hosted on Anthropic) has the wider selection. Seventeen models offer adaptive thinking there through the Messages API:

| Family | Versions |
| --- | --- |
| Claude Fable | 5.2, 5.1, 5 |
| Claude Mythos | 5.2, 5.1, 5 |
| Claude Opus | 5.6, 5.5, 5, 4.8, 4.7, 4.6 |
| Claude Sonnet | 5.6, 5.5, 5, 4.6 |
| Claude Haiku | 5.5 |

Claude Models on Google Cloud (Google managed) lists exactly these models too.

Microsoft Foundry (hosted on Azure) lists seven models, also through the Messages API: Claude Opus 5.5, Claude Opus 5, Claude Opus 4.8, Claude Sonnet 5.6, Claude Sonnet 5.5, Claude Sonnet 5 and Claude Haiku 5.5. Each of the seven also appears under Anthropic hosting.

The gap comes to ten models. Three are Claude Fable versions and three are Claude Mythos versions. The remaining four are Claude Opus 5.6, Claude Opus 4.7, Claude Opus 4.6 and Claude Sonnet 4.6. The Opus family shows that the gap doesn't follow version order: Azure hosting lacks Opus 5.6 as well as Opus 4.7 and 4.6, while it covers the three versions between them.

Claude Mythos Preview is a separate case. It is missing from the adaptive thinking list under both Foundry hosting options, so choosing Anthropic hosting does not add it.